`assumptions` and `questions_for_estimator` expose process choices in the geometry estimate contract of Anthropic's claude-for-manufacturing plugin. In the worked example (sample data), operation 20 lists `assumptions: ["bore reamed to hold KC-1"]` for a bore toleranced +0.001/-0.000 in, where KC means a key characteristic labelled on the drawing. A separate question asks the estimator to verify that a flatness callout can be held by facing on the mill with no grinding:

```yaml
questions_for_estimator:
  - "KC-3 flatness 0.001 in on datum A: op 30 assumes it is held by facing on the VMC, no grind. Confirm against demonstrated capability."
```